Two engineers on a customer-review tagging service notice that their configuration files disagree. One file names the model with a date on the end, the other without, and they worry that staging and production are calling different models on the Claude API.

Both strings point to Claude Haiku 4.5. The model ID on the Claude API is `claude-haiku-4-5-20251001`, a pinned snapshot. The shorter string, `claude-haiku-4-5`, is a convenience alias, meaning a name that resolves to another ID, and it resolves to that pinned snapshot.

```
Pinned snapshot: claude-haiku-4-5-20251001
Alias:           claude-haiku-4-5
```

To end the confusion, the team can write one form in both files. Using `claude-haiku-4-5-20251001` names the snapshot directly, while the alias saves typing the date.